**Finding a page a colleague sent over**

An analyst remembers that a teammate shared a hosted churn dashboard with her, but when her TypeScript Agent SDK assistant enumerates published pages, only her own appear. She has started keeping links in a spreadsheet.

The `Artifact` tool handles this with `action: "list"`, which enumerates published artifacts, the hosted pages made from local `.html` or `.md` files. What comes back depends on `scope`. Its default, `"mine"`, covers artifacts the user owns, which explains her result. `"shared"` returns artifacts that other people shared with her, and `"all"` returns both groups.

```json
{ "action": "list", "scope": "shared" }
```

Only `limit` and `scope` may accompany a `"list"` action, so publish fields such as `file_path` or `url` stay out of the call. The tool is off by default in Agent SDK sessions.